Two very different workloads share one model at a podcast hosting company. Claude Opus 5 writes episode blurbs in bulk, where cost and wait time matter, and it also powers an agent that reworks the company's audio-upload service. Both currently run with identical settings.

The effort parameter, which controls how much the model thinks, should be tuned per workload. Begin at the default, `high`, and let your own evals decide the direction:

- **Down:** `low` and `medium` give strong quality on Claude Opus 5 at a fraction of the tokens and latency of higher settings. Use them liberally wherever quality holds; they are the primary control for token cost and response time.
- **Up:** `xhigh` suits demanding coding and agentic work.

The blurbs are candidates for `low` or `medium` if eval scores stay acceptable, while the upload-service agent is a candidate for `xhigh`.